**Q: Someone told me that cloud availability was part of why Gradial went with Claude. True?**

It is true. Claude's availability across AWS, Azure and GCP reinforced Gradial's decision to use it, according to Anthropic's case study of the enterprise marketing platform. Running on those three cloud providers lets Gradial meet compliance requirements for highly regulated customers in financial services and healthcare. Gradial deploys Claude both directly and through different cloud providers, integrated into the larger execution harness that its team built. Cloud availability supported a choice that also rested on evaluation results: the long context window and structural awareness were what separated Claude models from the others Gradial tested.